**The final Helm upgrade of gateway setup stops early**

Installing the egress gateway for self-hosted Claude Managed Agents on Kubernetes ends with `helm upgrade cma kubernetes/chart --namespace cma -f cma-values.yaml --wait`, which switches the sandboxes over to the gateway. That run can halt and report a conflict involving `.spec.replicas`. Recovery takes two actions in order: scale the dispatcher to a single replica, then issue the identical upgrade a second time. The scaling command is `kubectl -n cma scale deployment cma-dispatcher --replicas=1`.